**Q: What does lesson one of Claude Academy's "AI Fluency for small businesses" actually cover?**

The opening lesson has three learning goals. By the end of it, you should be able to define AI Fluency, which the course describes as using AI efficiently, effectively, ethically and safely, and explain why it matters for small business owners. You should also be able to put your own values, goals and constraints into words so that your collaboration with AI works better. Finally, you should be able to identify your objectives for integrating AI tools and capabilities into your business operations. The lesson after it moves on to the 4D Framework.